**I've been running Qdrant for a while now, and my headaches are mostly things like upgrades and slow searches. I assumed the Qdrant Skills plugin was just about writing SDK code. Is that all it does?**

No, SDK usage is only one of eight areas. According to its listing in the Claude plugin marketplace, Qdrant Skills, which Qdrant makes, offers agent skills for Qdrant vector search covering scaling, performance optimization, search quality, monitoring, deployment, model migration, version upgrades and SDK usage. Your two headaches both appear on that list: version upgrades are named outright, and slow searches fall under performance optimization. Search quality is listed as a topic separate from performance, and model migration is listed separately from version upgrades.